**Q: Changed the Custom audience mapping in Keycloak as a test, and the Claude Managed Agents deployment log shows `invalid_grant`. Did I break something?**

That is the passing result. When you test a Keycloak realm that accepts workload authorization grants from a self-hosted Claude Managed Agents deployment, altering the **Custom audience mapping** value must yield an `answer` of `invalid_grant` in the session's deployment log.

The mapping lives on the **Advanced** tab of the deployment's client and normally goes from the identity provider to the realm's issuer URL, for example `https://keycloak.example.com/realms/tickets`. Restore the original value and have the test agent repeat the tool call in a new session. That second call must work.